Priya is a developer at a small design agency. The founder keeps asking her whether software could take over the routine of checking his week, writing up notes before meetings and drafting his replies. She wants a guided practice project before building anything real.

The Chief of Staff Agent exercise suits her. It is a breakout, meaning one of the hands-on exercises, in Anthropic's `anthropics/agent-sdk-workshop` repository, and it lives in the folder `02-breakouts/chief-of-staff`. In it she builds an agent that manages an executive's calendar, prepares meeting briefings and drafts communications, which are the three jobs her founder described. The stated aim is workflow automation that lets one senior person operate at the leverage of three. She starts it from the repo root:

```bash
./workshop breakout chief-of-staff
```